A data engineer spots a wrong start time in the write-up of yesterday's pipeline failure and worries that fixing it will leave two versions in the channel. With the `incident-postmortem` skill of the claude-tag-oncall plugin for @Claude in Slack, that does not happen. The postmortem is edited in place as corrections come in, with no extra copies. By default it is pinned as the incident's final pinned post, replacing the investigation status pin. There are two exceptions to the default. The pin is skipped if the person asks not to have it. And when the person, or the team's conventions, keep write-ups elsewhere, the postmortem is written there and only a link is posted in the incident channel.